# Front-end FAQ: pages for a connector that offers sign-up with Claude

These answers are for designers and front-end developers whose product lets new users sign up with Claude while adding its connector. Signing in with Claude is a Beta Service, so endpoints, parameters and behavior can change during the beta, and it might not be suitable for production use.

**Claude already shows a dialog box with Continue with Claude. Why change our login page?**
Someone who created an account through Claude never set a password with your product. When that person returns, a Claude sign-in button placed beside your other login options is how they get back in. The login page also has to keep serving people who never see Claude's dialog box, and you need a plan for people who lose access to Claude.

**Do we have to build a landing page for people arriving from Claude?**
No. When Claude's request carries `idp_hint=claude`, the parameter that asks you to sign the person in with Claude and skip your login form, you may send them directly to Claude's approval page. A page of your own is optional. If you build one, give it a single button worded with one of the allowed phrases.

**Why should that optional page name our product?**
The visitor might have come from a plugin, meaning a bundle of connectors and tools, that somebody else published.

**Can new users go through our onboarding steps?**
Yes, if you have sign-up steps, show them to a new account in the same browser session. Keep them brief, since Claude's request lasts 30 minutes.

**What screen size should we design for?**
Your pages might open in a small browser window or in a phone's browser. Check the login, sign-up and permission pages at that size.